Twelve correct answers out of twenty was the score that Claude reached on a set of hard insurance questions that had stumped other AI models. The figure comes from Gordon Wintrob, co-founder and CTO of the insurance platform Newfront, who said the result required no changes to Newfront's system. The twenty cases were Newfront's toughest, and Anthropic's case study reports the score without specifying which Claude model version was tested.